An IT administrator is writing an internal guide for staff who query their Clear Street data through Claude. He wants the exact tool names that deal with accounts and legal entities, so readers can recognize them.

Every tool listed for the Clear Street Studio connector carries the prefix `studio-public-api.`. The account and entity tools include:

```
studio-public-api.get_account
studio-public-api.get_entity
studio-public-api.get_account_pnl_summary
studio-public-api.get_entity_pnl_summary
studio-public-api.fetch_account_activity
studio-public-api.fetch_account_real_time_activity
studio-public-api.fetch_entity_activity
studio-public-api.fetch_entity_real_time_activity
```

They come in pairs, one name for an account and one for an entity. The connector's marketplace listing describes related abilities: P&L (profit and loss) summaries across accounts, and activity search for an account or a legal entity over a date range. His guide can also note that, per the listing, the connector is read-only and needs a Clear Street Studio login with AI connector access enabled.